**Q: What's the order of calls to get from an empty page to a joined meeting with Zoom Component View?**

Zoom Meeting SDK Web Component View takes four steps: create the client, get the container element, initialize, then join. The Component View skill in the partner-built Zoom plugin for Claude warns that the client should be created once, not on every render. Errors are caught in try/catch.

```javascript
const client = ZoomMtgEmbedded.createClient();

async function joinMeeting() {
  try {
    const meetingSDKElement = document.getElementById('meetingSDKElement');
    await client.init({
      zoomAppRoot: meetingSDKElement,
      language: 'en-US',
    });
    await client.join({
      signature: signature,
      sdkKey: sdkKey,
      meetingNumber: meetingNumber,
      userName: userName,
      password: password,
      userEmail: userEmail,
    });
  } catch (error) {
    console.error('Failed to join:', error);
  }
}
```

Both `init()` and `join()` are awaited, and `init()` runs first.